**`agent.tool_use`, `agent.mcp_tool_use` and `agent.custom_tool_use` under human approval**

`agent.tool_use`, `agent.mcp_tool_use` and `agent.custom_tool_use` are the three events that report tool calls in Claude Managed Agents (beta), and all of them can require human approval. Whenever one carries an `evaluated_permission` of `"ask"` (`evaluatedPermission` in Java and PHP, `EvaluatedPermission` in C# and Go), send one `user.tool_confirmation` event for that call. Confirming an event with any other value gets a 400 error from the API, and that includes calls the server denied under `auto`. On Amazon Bedrock, `agent.custom_tool_use` has `evaluated_permission` only if one of the agent's custom tools sets a `permission_policy`.